A theatre's props-and-costume agent has grown three slightly different request builders: one for the first question, one for after a lookup and one for follow-ups. The stage manager's developer wants to know whether all three are necessary.

One is enough. Anthropic's multi-turn inventory agent, written in Python for the Claude API, sends every request in every turn through a single function:

```python
def send() -> Message:
    response = client.messages.create(
        model="claude-opus-5-6",
        max_tokens=16000,
        thinking={"type": "adaptive", "display": "summarized"},
        system=SYSTEM,
        tools=[get_record],
        messages=messages,
    )
    return response
```

`SYSTEM` is the system prompt and `get_record` is the lookup tool's definition. The model, the token limit, the adaptive thinking setting, the prompt and the tool list are identical on each call. Only the shared `messages` list grows, as questions, whole responses and tool results are appended to it.